**Q: We run Claude Code through Amazon Bedrock with Sonnet 4.6, and my sessions keep opening in Manual mode. Is auto mode just not offered on cloud providers?**

It is offered. Auto mode, the permission mode in which a classifier model reviews actions instead of you, is available by default on Amazon Bedrock, Google Cloud's Agent Platform, Microsoft Foundry, and signed-in Claude apps gateway sessions. The supported models there are Claude Opus 4.6 or later, Sonnet 4.6 or later, Haiku 5.5, and the Fable models.

Check your Claude Code version. On those providers, Opus 4.6 and Sonnet 4.6 need v2.1.328 or later, and Haiku 5.5 needs v2.1.293 or later. If an interactive session on one of those models starts in Manual mode on an earlier version, update Claude Code.